Ingrid leads a platform team and already charts Claude Code spend in dollars. Her director now asks which models and skills consume the most tokens, and she is about to estimate it in a spreadsheet.

Claude Code's OpenTelemetry token counter, `claude_code.token.usage`, answers this directly. It increments for the same requests as the cost counter, `claude_code.cost.usage`. Besides the standard attributes, it carries `type`, `model`, `query_source`, `effort` and `speed`, which is `"fast"` when the request used fast mode and absent otherwise.

For attribution she can group by `agent.name`, `skill.name`, `plugin.name`, `marketplace.name`, `mcp_server.name` or `mcp_tool.name`. These follow the cost counter's definitions and redaction, so agent, skill, plugin and MCP names can appear as `"custom"` or `"third-party"`. This setting shows the real names:

```bash
export OTEL_LOG_TOOL_DETAILS=1
```

Even then, `marketplace.name` is emitted only for official-marketplace plugins.